The Claude 4.x generation still has five current, Active models on the Claude API. Three are Opus (`claude-opus-4-8`, `claude-opus-4-7`, `claude-opus-4-6`) and one is Sonnet (`claude-sonnet-4-6`), and these four each provide 1M context and 128K output. The fifth is Claude Haiku 4.5, alias `claude-haiku-4-5`, whose limits are lower at 200K context and 64K output.